The "Sources and as-of" line in the Data Note, the provenance part of the prep doc built by the pre-meeting skill of Anthropic's Claude for Financial Advisors plugin, is the one home for links that a read returned under `sources:`. Each link goes there whole, beside its system's name, whatever the read's status. It is never repeated on another line and never set out in a separate list of links. Research platform entries are the exception: an article's title stays linked to its `source_url`, and a chart's "View the chart" link stays beside the point it supports.